A developer building a new Model Context Protocol (MCP) server for Claude.ai should use Streamable HTTP transport, while someone who already runs a server on Server-Sent Events (SSE) should consider migrating it to Streamable HTTP. The second item is worded more softly, as something to consider. Both actions come from "Streamable HTTP recommended for new MCP servers", an SSE deprecation announcement in anthropics/claude-ai-mcp on GitHub that remains a draft needing comms review.